**Q: What should I ask our network team for? Their forward proxy normally demands a login, and I'm deploying a Claude Enterprise MCP tunnel with Helm.**

A: Ask for a rule that lets the tunnel stack through the forward proxy without credentials. That's the preferred arrangement when the proxy requires them.

The stack gets the forward proxy's address from the `HTTPS_PROXY` environment variable, set in `values.yaml` under `setup.extraEnv` and `tunnel.client.extraEnv`. Credentials don't belong in that address, because it's stored in both the pod spec and the Helm history. With the rule in place, the entry carries only a scheme, host, and port:

```yaml
- {name: HTTPS_PROXY, value: "http://proxy.example.corp:3128"}
```

Note that the address begins with `http://`.